**Tools versus hooks in the Claude Agent SDK**

Tools and hooks in the Claude Agent SDK differ in who calls them and when. A tool is called by the model in the middle of a turn. A hook is called by the SDK on a lifecycle event, such as `PreToolUse` before a tool runs or `Stop` when the agent turn completes. The model knows about tools, whereas hooks are invisible to it.